**Does the elapsed-time clock help an agent team as much as a single Claude agent?**

*Our setup is a lead agent that can start helpers. Should we expect the same drop in run time?*

Expect less, going by Anthropic's DRACO deep research results for Claude Opus 5.5 at `medium` effort on the Claude API. The team was faster to begin with: without any time changes, it needed about half the single agent's time on the typical task and scored 3.3 points lower (95% interval 2.1 to 4.6 lower).

Adding a "time matters" sentence and an elapsed-seconds clock to the team took off a further 17% of time and 20% of cost on the typical task, and its score fell 1.6 points (95% interval 0.3 to 2.8 lower). The lead rarely started helpers in these runs.